# Lab exercise: fill the Claude prompt cache without generating a token

**Goal.** Load a system prompt into the prompt cache ahead of any real user request, a technique called pre-warming. Latency-sensitive apps do this with system prompts or tool definitions because it can shrink the cache-miss penalty on the first interaction and lower time-to-first-token (TTFT).

**Step 1.** Run this with the Anthropic Python SDK, substituting a system prompt long enough to meet the minimum cacheable token count for your model and platform.

```python
import anthropic

client = anthropic.Anthropic()

prewarm = client.messages.create(
    model="claude-opus-5-6",
    max_tokens=0,
    system=[
        {
            "type": "text",
            "text": "You are an expert software engineer...",
            "cache_control": {"type": "ephemeral"},
        }
    ],
    messages=[{"role": "user", "content": "warmup"}],
)
print(prewarm.stop_reason)  # "max_tokens"
print(prewarm.content)  # []
print(prewarm.usage)
```

**Step 2.** Explain what happened. Because `max_tokens` is 0, the Messages API read the prompt into the model, wrote the cache at the `cache_control` breakpoint, and returned at once.

**Step 3.** Replace `"warmup"` with another word and predict the result. The user message is a placeholder that gets read but never answered, and any string containing non-whitespace characters serves.

**Step 4.** Inspect the reply. It is an ordinary `message` object whose `content` is `[]`, whose `stop_reason` is `"max_tokens"` and whose `stop_sequence` is `null`. The `usage` block is fully populated and reports `output_tokens: 0`. In Anthropic's example response for `claude-opus-5-6`, that block also holds `cache_creation` split by TTL (5120 under `ephemeral_5m_input_tokens`, 0 under `ephemeral_1h_input_tokens`), an `iterations` array with one `"message"` entry that repeats the counts, `service_tier: "standard"` and `inference_geo: "global"`.

**Caution.** Adding `stream: true` to a `max_tokens: 0` request gets it rejected with an `invalid_request_error`.